**Q: I've never built an app in my life, so bear with me. With Jotform App Builder in Claude, I gather I just say what I want and then keep chatting to fix it up. Have I got that right?**

Yes, that matches how the Claude marketplace listing for Jotform App Builder describes it. You describe what you want to build, and according to the listing the connector generates a ready-to-use app from that description. You can then refine the app through conversation in Claude. The listing's wording is: "Simply describe what you want to build, and Jotform App Builder generates a ready-to-use app that you can refine through conversation." So the first result is a starting version you can keep changing. The listing also says no coding is involved.